A crash took down the question-answering worker for a home-appliance manual site. The supervisor brought it back within seconds, yet the new process could not reach the Claude API, even though the identity token on disk had plenty of time left before expiring.

Expiry was not the issue. The worker signs in with Workload Identity Federation (WIF), which exchanges a JWT from the site's identity provider for a short-lived Anthropic access token. By default, a JWT with a `jti` claim can be exchanged just once. The first process had already spent the token in the file, so the restarted one presented a used JWT and was refused with `jti_reused`. An SDK refresh that rereads an unrotated token file fails the same way.

The restarted worker needs a JWT that has never been exchanged. The rejection reason can be confirmed on the Claude Console's authentication history page.